**Which response carries the `refresh_token` when signing users in with Claude? I've been looking for it in the callback URL.**

The callback brings the authorization code, `state` and `iss`. The refresh token comes one step later, in the response to the code exchange (Step 3), where you send the code and code verifier to `auth.claude.com`. It appears there when **Offline access** is on in the app's **Permissions** tab and your `scope` included `offline_access`.

Hold on to it while you validate the ID token (Step 4). When you create or link the account (Step 5), save it next to the user's `sub` claim, replacing any refresh token that you stored for that user before. Sign in with Claude is a beta service, and these details can change.